A news briefing app pairs a server tool with its own background translation job. The translation finishes while Claude's response is paused, and the developer sends it at once. Claude tells the user that it saw odd text in the other tool's output, then waits.

This can happen with async tools in the Claude Messages API. The response held a `server_tool_use` block with no result yet, and its `stop_reason` was `pause_turn`. The same applies to an `mcp_tool_use` block. The API accepts a late result, one sent after a call's first result, alongside a paused response, but the model might read it as text inside the other tool's output.

The app should return the paused response with no `user` message following it. The translation's late result goes out after the next response that isn't paused.